Enterprise-managed auth in Claude is, according to Anthropic's June 18, 2026 announcement, the first implementation of the Enterprise-Managed Authorization extension to the Model Context Protocol (MCP). It is built on an open standard, so any connector can support it. That includes the custom connectors a company's own teams build, and all of them work the same way for every Claude customer.